# Case walkthrough: from a failed link to a first answer in Claude Desktop

Sam is on a Pro plan and sets up Personal Finance, Claude's US-only beta for Pro, Max, and Ultra plans that reads bank accounts through Plaid.

1. **The link fails.** Claude Desktop opens Plaid in Sam's default browser, which is signed in to a different Claude account. From Desktop, that browser must use the same account. Sam fixes this, finishes in the browser Claude opened, and avoids reloading Plaid's page. Those last two rules also cover failed links from Android.

2. **The bank isn't listed.** Sam waits a minute or two and reopens Personal Finance. The bank is still missing, so Claude didn't save it. Sam links it again, finishes within 10 minutes, doesn't close Plaid, and returns to Claude immediately.

3. **No transactions appear.** They arrive after a few minutes of syncing. Had the bank requested a new sign-in, Sam would have selected "Sign in again." Had nothing loaded after a day, the options were waiting for the bank or relinking, with "Switch to the new link" if asked.

4. **A chat ignores the accounts.** That chat had already run code, and chats that ran code, made files, or began from an artifact can't use linked accounts. Sam checks that Plaid is on, starts a new chat outside a project, and asks Claude to use the linked accounts.

5. **Automation is ruled out.** Sam wants a scheduled spending summary, but Claude can't use linked accounts in scheduled tasks, Cowork tasks, or Claude Code, and may not manage it in a project.